How many pages, from which sites, found where, cited or not, and how long: each of these questions about Claude's basic web fetch in the Messages API has a matching optional field. The count is `max_uses`. Sites are set through `allowed_domains` or `blocked_domains`, which are mutually exclusive. The origin of URLs is `url_sources`, citing is `citations`, and length in tokens, such as `100000`, is `max_content_tokens`. All six sit beside `type` and `name` in the definition of `web_fetch_20250910`.